**Q: Managed Agents MCP server, TypeScript quickstart: any tools for deleting sessions, environments, vaults?**

None. The TypeScript MCP server for Claude Managed Agents in anthropics/claude-quickstarts (`managed-agents/mcp-server-typescript`) deliberately keeps these endpoints away from the chat model, each group for its own reason:

- `sessions.delete` and `environments.*` are destructive infrastructure operations.
- `vaults.*` and `credentials.*` deal with secrets.
- `sessions.resources.add` needs tokens or file IDs that the chat user won't have.

The server does offer an `archive_session` tool among its nine tools, but it has no tool that wraps `sessions.delete`.